"Environment only" marks a self-hosted Claude Managed Agents setting that has to stay out of the YAML settings file. If it appears there, the server doesn't start. The counterpart label in the configuration reference is "File only", which marks a setting that has no environment variable, leaving the settings file as the place to set it. Check for either label before choosing where a value goes.